There are two exceptions to `"response_inclusion": "excluded"` on Claude's web fetch tool (version `web_fetch_20260318` or later). Results from fetches that Claude called directly are always returned in full, and so are results from code execution calls that paused before completing. The Claude API keeps them so that the developer can send them back in the next request. Exclusion covers only results consumed by a code execution call that completed in the same response.